**Should the rule name my Kubernetes service account, like `system:serviceaccount:...`?**

*My pod uses Entra Workload Identity on AKS and goes through Entra before calling Claude.*

Not on this path. Anthropic's federation rule sees the Entra-issued token, so it matches the managed identity's object ID (`oid`) and your tenant ID (`tid`):

```json
{
  "name": "azure-inference-worker",
  "issuer_id": "fdis_...",
  "match": {
    "audience": "<APP_ID>",
    "claims": {
      "oid": "<object ID>",
      "tid": "<TENANT_ID>"
    }
  },
  "target": {
    "type": "service_account",
    "service_account_id": "svac_..."
  },
  "workspace_id": "wrkspc_...",
  "oauth_scope": "workspace:developer",
  "token_lifetime_seconds": 600
}
```

The `svac_...` target is an Anthropic service account, not the Kubernetes one. `<APP_ID>` is the client ID of the app registration that represents the Claude API audience. The `system:serviceaccount:...` subject belongs in the federated credential on the Azure managed identity.